**Q: To rotate a vault credential, do I resend everything, meaning server URL, token endpoint and client secret too? Most REST updates I've used want the full object.**

This one doesn't. A Claude Managed Agents vault credential is rotated in place, and the Go SDK's beta `Update` call can carry only the values a token refresh changed: access token, expiry and refresh token.

```go
_, err = client.Beta.Vaults.Credentials.Update(ctx, credential.ID, anthropic.BetaVaultCredentialUpdateParams{
    VaultID: vault.ID,
    Auth: anthropic.BetaVaultCredentialUpdateParamsAuthUnion{
        OfMCPOAuth: &anthropic.BetaManagedAgentsMCPOAuthUpdateParams{
            AccessToken: anthropic.String("xoxp-new-..."),
            ExpiresAt:   anthropic.Time(time.Date(2026, time.May, 15, 0, 0, 0, 0, time.UTC)),
            Refresh: anthropic.BetaManagedAgentsMCPOAuthRefreshUpdateParams{
                RefreshToken: anthropic.String("xoxe-1-new-..."),
            },
        },
    },
})
```

The credential's ID is positional, and the vault's ID travels in the params.